Session IDs from a furniture retailer's assembly-help agent keep starting with `sesn_01…`, although the YAML file sets `server.id_marker` to `local`. The developer needs to know which value is winning.

A self-hosted Claude Managed Agents server ranks its inputs: an environment variable overrides the settings file, and the file overrides the default. A leftover `CMA_SERVER__ID_MARKER` set to `none` would explain the IDs.

The startup log settles it. It lists every setting that was set, plus most defaults, each with its origin, and prints `***` in place of a secret:

```
server.addr=0.0.0.0:8400 (file)
```

On the Docker Compose stack, avoid variables for settings that belong in the file unless Anthropic's instructions for a feature call for one. If the file depends on that setting, `docker compose up` can fail and leave the server down.